A developer maintains a hotel front-desk assistant that looks up bookings through tools. Her current integration has thinking turned off so that guests get quick replies, and she wants comparable behavior after moving to Claude Sonnet 5.5.

The setting she needs on the Claude API is the `between_tools` thinking type, which runs Claude Sonnet 5.5 without up-front thinking, meaning the reasoning the model would otherwise do before it starts responding. No thinking setting on this model is lower, and integrations that have thinking off today should move to it. She adds this field to the request:

```json
"thinking": {"type": "between_tools"}
```

She also checks her effort level, the main control over how much the model thinks. Claude Sonnet 5.5 accepts `between_tools` only at `high` effort or below, and `high` is the default on the Claude API.